A platform engineer copied a colleague's environment variables to a new machine that connects through a different cloud provider. Since then, Claude Code holds back checked actions on every retry, and the message names a model he recognizes from the copied file.

The message is auto mode's `temporarily unavailable` notice, shown when the model that classifies actions is unavailable. If it returns on every retry and names the model set in `CLAUDE_CODE_AUTO_MODE_MODEL`, he should check that the API or cloud provider his session runs on serves that model ID.

If the provider doesn't serve it, there are two fixes. He can set the variable to a model ID the provider serves, or unset it so that Claude Code uses the default classifier model:

```bash
unset CLAUDE_CODE_AUTO_MODE_MODEL
```